**Design note: server-side clearing for a Claude API agent with extended thinking and the memory tool**

**Problem.** Our agent reads many files, uses extended thinking, and saves notes through the memory tool, which writes to persistent external storage. Each file read adds a `tool_result` block that is charged against the input-token budget on all following turns, even when the agent has finished with it. File reads are re-callable, so the full text rarely needs to travel forward.

**Decision 1: use the native edit.** We adopt `clear_tool_uses_20250919`, enabled through the `context-management-2025-06-27` beta. Token counting and triggering happen on the server, and the pairing between `tool_use` and `tool_result` blocks is preserved for us.

**Decision 2: exempt the memory tool.** The edit allows specific tools to be left out of clearing, an option that is useful when the memory tool runs alongside it. We apply the exemption to that tool.

**Decision 3: clear thinking blocks as well.** Extended-thinking blocks have their own context edit, `clear_thinking_20251015`. Its configuration has the same shape as the tool-result edit, with a different `type`.

**Constraint: order.** With both edits in one request, `clear_thinking_20251015` has to be the first entry in the `edits` array. Our order is:

1. `clear_thinking_20251015`
2. `clear_tool_uses_20250919`

**Observability.** A response in which tool-result clearing fired carries `context_management.applied_edits`. It details the number of tool uses cleared and the number of tokens freed. We log both values for each firing, so that the effect of the trigger setting is visible.